Whether a Google Cloud deployment of Claude is Anthropic managed or Google managed, schema enforcement on tool inputs is available there as a stable feature. The status is the same on Amazon Bedrock, Amazon Bedrock (bedrock-runtime), Claude Platform on AWS, Microsoft Foundry, and the Claude API itself. The capability is strict tool use, which a developer enables by putting `strict: true` on a tool definition.